**Briefing: the Pydantic AI plugin in the Claude marketplace**

Pydantic AI is the name of a plugin listed among the plugins in the Claude marketplace on claude.com, at https://claude.com/marketplace/plugins/pydantic-ai. The plugin is meant for people who write Pydantic AI code, and its listing states the purpose in one sentence: "Write accurate Pydantic AI code from the start."

The listing describes what the plugin offers along two lines. The first is the kind of guidance it supplies, and the listing names three kinds: up-to-date patterns, decision trees and common gotchas. A pattern is an established way of structuring code, a decision tree is a series of branching questions that leads to a choice, and a gotcha is a pitfall that is easy to miss.

The second line is the subject matter. According to the listing, the guidance covers five areas of Pydantic AI work: agents, tools, structured output, streaming and multi-agent apps.

Both the aim of accurate code and the description of the patterns as "up-to-date" are the listing's own claims about the plugin. Besides the description, the marketplace page has an install option, a "View source" link to the plugin's source and an install count, which read 5,251 when the page was recorded.